**We run Claude Models on Google Cloud (Anthropic managed). Do I need to be an Organization Admin to configure CMEK there, like on Claude Platform?**

No. On Claude Models on Google Cloud (Anthropic managed), the `roles/claude.admin` IAM role takes the place of Organization Admin, and you open the Claude Console from Google Cloud. The rest of the Claude Platform prerequisites still apply to you, along with every prerequisite that names no specific product.

The role needed to set up customer-managed encryption keys (CMEK) with Google Cloud KMS differs by product:

| Product | Required role |
|---|---|
| Claude Platform | Organization Admin |
| Claude Enterprise | Owner or Primary Owner |
| Claude Models on Google Cloud (Anthropic managed) | `roles/claude.admin` IAM role |